How often has an invoice been chased, how late is it, and how much remains unpaid? In a Zoho Books close, the month-end-prep skill of Anthropic's Small Business plugin points Claude to specific fields. Chase history is in `reminders_sent` and `last_reminder_sent_date`. Lateness is in `status` and `current_sub_status`, with `overdue` giving `due_days` as text. The unpaid amount is `balance`, and the full document amount is `total`. An attached file shows in `has_attachment`. Base-currency values sit in the `bcy_*` fields, while each document has its own `currency_code` and `exchange_rate`.